**Worked example: moving a status update into Claude artifacts**

Priya, a project lead on a Claude Team plan, used to build her status doc and team deck by hand. Her admin has turned on the doc and deck experiences, which are paid-plan features, so both deliverables can start as artifacts: outputs that Claude creates in a window alongside the conversation.

**Step 1: create the doc.** After talking through the project with Claude, she asks for a status doc with a chart of data from her connected tools. Claude Docs drafts the page and places the chart in it.

**Step 2: derive the deck.** In the same conversation she writes, "turn this doc into a deck," and Claude Slides lays out the presentation.

**Step 3: set access person by person.** Both artifacts are private until she shares them. Working on desktop (sharing is changed on desktop or web), she adds people by name or email and picks what each one can do:

- Her co-lead gets edit access to the doc, so the two can work in it at the same time.
- The wider team gets view access to the doc. A doc offers only view and edit.
- Her manager gets comment access to the deck. Decks and designs offer view, comment, or edit.

Each recipient needs a Claude account to open what she shared. Because this is a Team plan, links stay inside the organization by default.

**Step 4: bring the chart up to date.** A week later the numbers in the connected tools have moved, but the doc's chart has not. Priya asks Claude to pull fresh data from those tools and update the chart, which is the way to get the latest numbers into a Claude Docs chart.